The config profile in the Claude for Manufacturing plugin is made of two artifacts. The first, the `## Plant context` block, is a Markdown file at `profile_path`, which `plant_setup.py find` locates; it is kept on the private `Plant setup: <company>` page, and every skill reads it at run time by heading match. The second, the `## Plant rates` block, is a Markdown file at `rates_path`, kept on the private `Plant rates: <company>` page. Its readers are the skills that price, following `shared/secret-config.md`.